**Long chat session, and each user turn attaches just three photos. Why did turn seven hit Claude's many-image dimension limit?**

The threshold looks at the whole API request, and your seventh request resends the earlier turns: 7 × 3 makes 21 images. With more than 20, a stricter per-image dimension limit covers all of them. Every `image` block counts, whether it is new, resent from a previous turn, or nested in `tool_result` content like a screenshot returned to the computer use tool. On Amazon Bedrock and Claude Models on Google Cloud (Google managed), document blocks such as PDFs add to the total as well.

Resize images so that neither dimension exceeds 3,000 px, or hold the request to 20 image and document blocks at most.